**Questions and answers: why a Managed Agents deployment stopped running**

These answers concern scheduled deployments in Claude Managed Agents and the webhooks, identified by `data.type`, that describe them.

*We received `deployment.paused` and nobody paused anything. What happened?*
A deployment pauses on request, and it also pauses by itself when a scheduled run hits a non-recoverable error. An archived subagent, an archived environment or a missing environment causes this.

*Could a rate limit have paused it?*
No. Rate limits count as recoverable failures, and those never auto-pause a deployment.

*Where is the error?*
The failed run is announced by `deployment_run.failed`, meaning it created no session. Fetch the deployment run identified by `data.deployment_run_id` and read `error.type` and `error.message`. Its counterpart, `deployment_run.succeeded`, points to a run that holds a `session_id`.

*Which events reveal an environment problem?*
`environment.archived` and `environment.deleted`. Archiving an environment that is already archived emits nothing, whereas deleting an archived one does emit `environment.deleted`. The other two types are `environment.created` and `environment.updated`, and the latter requires at least one changed field.

*How do we know the schedule is back?*
`deployment.unpaused` signals that the schedule resumes.

*We got `deployment.archived` without touching the deployment. Why?*
Archiving or deleting an agent can archive a deployment as a consequence. Look for `agent.archived` or `agent.deleted`.

*What other deployment types exist?*
`deployment.created`, `deployment.updated` for property changes such as an edited schedule, and `deployment.deleted` for permanent deletion.